**Q: My routine for a weird AI answer is to ask again and hope. Got a better method?**

Claude Academy's course "AI capabilities and limitations" gives a three-step diagnostic for any unexpected output:

1. Name which property is in play: Next Token Prediction, Knowledge, Working Memory or Steerability.
2. Place the task on that property's spectrum from capability to limitation.
3. Apply a targeted fix instead of a generic retry.

If the trouble is working memory, for instance, re-supplying critical information is a targeted fix. The course also connects the four properties to the 4D Framework (Delegation, Description, Discernment, Diligence) and has you practice calibrated trust by locating tasks on each continuum.